The `format` argument of the Claude PHP SDK's `#[Constrained]` attribute sets a string format on a field of a structured outputs model, the class that defines the JSON schema Claude's response follows. It belongs to the API-enforced constraints, so it is sent in the schema rather than moved into the description.

```php
#[Constrained(format: 'email')]
public string $email;
```

This distinguishes `format` from the string length arguments `minLength` and `maxLength`, which the SDK strips from the sent schema and validates against the response on its own.